The wording of `model_request_failed_error` varies by model provider when it appears on every turn after self-hosted Claude Managed Agents is rolled back to 0.16.x or earlier. On the Claude API, the error says `The block is bound to a different conversation`. On other providers, it says `the model request failed with status 400`. Either text marks an existing session that can continue after your next upgrade, so start a new session in the meantime.